**Q: I've used the Zoom REST API for a while but never the recordings side. What call lists my cloud recordings between two dates, and what date format does it take?**

The Recording & Transcription guide in the partner-built Zoom plugin for Claude (anthropics/knowledge-work-plugins) sends a GET request to `https://api.zoom.us/v2/users/me/recordings?from=${from}&to=${to}` with an `Authorization: Bearer` header. It builds `from` and `to` as date-only strings by calling `toISOString().split('T')[0]`, which keeps the part before the time. The guide then reads the results from `response.data.meetings`.

```javascript
const from = new Date(Date.now() - 7 * 24 * 60 * 60 * 1000).toISOString().split('T')[0];
const to = new Date().toISOString().split('T')[0];

const response = await axios.get(
  `https://api.zoom.us/v2/users/me/recordings?from=${from}&to=${to}`,
  { headers: { 'Authorization': `Bearer ${accessToken}` }}
);
```